A support lead at a software firm is writing a runbook for the on-call team. She wants one entry for each labeled failure in a family that all begin with the same word, and she needs the exact spellings so that log searches work.

The family is the set of compaction errors in the Claude Messages API. There are nine error-details objects, and each has an `error_code` field with one fixed value:

- `compaction_block_ambiguous`
- `compaction_block_misplaced`
- `compaction_content_mismatch`
- `compaction_incomplete_turn`
- `compaction_nothing_to_summarize`
- `compaction_signature_invalid`
- `compaction_too_many_tool_references`
- `compaction_tool_changes_mismatch`
- `compaction_unavailable`

Each object's name follows its code. `CompactionUnavailableErrorDetails`, for example, looks like this:

```json
{ "error_code": "compaction_unavailable" }
```

Her runbook needs nine entries, one per code.